**Q: I use the tool runner in the Anthropic TypeScript SDK for long loops. Can I ask it to compact between turns, and do tool calls always have to wait until the whole reply has streamed?**

Two releases in September 2026 addressed these. Version 0.127.0 (2026-09-18) added `compactBeforeNextTurn()` to the tool runner, which is the method to look for when you want compaction ahead of the next turn.

Tool calls don't always have to wait. Version 0.129.0 (2026-09-28) added the ability to start tool calls while the reply is still streaming, and it was added as an option. A project that wants both features needs 0.129.0 or later, since 0.127.0 has only the compaction method.